**I have an eligibility list version's ID. Which endpoint reads that one version?**

Use Get Eligibility List in the Claude API's beta User Profiles API, which reads one version of an eligibility list:

```http
GET /v1/user_profiles/eligibility_lists/{eligibility_list_id}
```

Your platform must be one that Anthropic has approved for this, since no other platform can call it. Two neighboring endpoints do different jobs. `GET /v1/user_profiles/eligibility_lists` lists the versions of the list that `policy` names, newest first, and adding `/content` to the end of the single-version path downloads that version's file. Both carry the same approval requirement.